The beta value `mcp-tunnels-2026-06-22`, sent in the `anthropic-beta` header, is what requests to the Claude API's Tunnels API require. A developer who rotates a tunnel's connector token, for example, adds `-H 'anthropic-beta: mcp-tunnels-2026-06-22'` to the curl command. Code built on these endpoints cannot count on a deprecation period before a change takes effect, since the Tunnels API is a research preview.